A logistics company runs its shipment-tracking backend on Java and wants a model to draft delay notices, with the calls going through the team's AWS account. The Anthropic Java SDK reaches Claude in Amazon Bedrock's `bedrock-mantle` endpoint, which serves the Messages API on AWS-managed infrastructure. The team keeps the usual `AnthropicOkHttpClient` builder and plugs in `BedrockMantleBackend.fromEnv()`, which reads the region from the environment through the default AWS Region provider chain. Both `anthropic-java` and `anthropic-java-bedrock` are needed as dependencies. A first request to Claude Opus 5.5 looks like this:

```java
import com.anthropic.bedrock.backends.BedrockMantleBackend;
import com.anthropic.client.AnthropicClient;
import com.anthropic.client.okhttp.AnthropicOkHttpClient;
import com.anthropic.models.messages.Message;
import com.anthropic.models.messages.MessageCreateParams;

void main() {
    AnthropicClient client = AnthropicOkHttpClient.builder()
        .backend(BedrockMantleBackend.fromEnv())
        .build();

    Message message = client.messages().create(
        MessageCreateParams.builder()
            .model("anthropic.claude-opus-5-5")
            .maxTokens(1024)
            .addUserMessage("Hello, Claude")
            .build()
    );
}
```